The policy-starter skill, in the ai-governance-legal plugin of Anthropic's claude-for-legal repository, holds Claude to a sourcing rule: "Source from published model policies, not from invention." Claude is to search for and read the ABA AI Toolkit, state bar guidance, ILTA's model policy, CLOC's templates, and peer-firm or peer-company policies that are public. It then cites what each of these says and adapts it for the team's draft AI usage policy.